**Is `read:compliance_org_data` free of personal information?**

*I was going to treat this Compliance Access Key scope as harmless, since it's just organization metadata and settings. Anything I'm missing?*

Yes. The scope also works through Claude's Admin API, where it reads more. There it covers your organization's plugins and plugin marketplaces, and that includes members' personal plugins and the files in them. It also reads the organization's connectors and the connector requests that members have made, which is in beta.

Those Admin API reads point to individual members. They carry user IDs, and some of them carry names and email addresses too. A key with only `read:compliance_org_data` can therefore still surface identifying details and personal plugin files, even without `read:compliance_user_data`.